Hoping to control how Claude's reasoning blocks are tied to a conversation, an engineer on a fantasy-football advisor adds a new option inside the thinking settings. The Claude API refuses it with a 400: `block_binding: Extra inputs are not permitted`.

The field `thinking.block_binding` belongs to a beta, and without the beta header the request is rejected. Where the controls beta is offered, the fix is to send the header:

```
anthropic-beta: thinking-binding-controls-2026-08-01
```

The beta is not offered everywhere. Where it is missing, the engineer removes `block_binding` and relies on strip-and-retry. That means answering an `Invalid signature in thinking block` error by stripping the named thinking block and every later one (all thinking blocks, if the history holds `role: "system"` messages or two same-role messages in a row), keeping text and tool calls, and resending.